Item B6 of Anthropic's binder-gauntlet skill gathers stability proxies for a designed binder: monomer pLDDT, design-vs-refold RMSD, inverse-folding or language-model log-likelihood, and helix capping and buried-polar sanity. The skill treats them as a sanity check, not a ranking, because de novo miniproteins are typically hyperstable (Tm > 70–90 °C). Item B7, designability, measures how well an inverse-folding model recovers the sequence of the designed backbone and how many alternative sequences refold to that backbone.